Fetching every RBAC (role-based access control) Group with the Anthropic Terraform provider takes no argument at all, because the `anthropic_rbac_groups` data source retrieves all items by default. Writing zero explicitly has the same effect:

```hcl
max_items = 0
```

When a ceiling on the count is wanted, the limit goes in that same Number argument. `max_items` is optional, and the data source has no other optional argument.